`client.beta.messages.create` is the Python SDK method for a Claude Fable 5.1 request that contains turn-scoped system messages. Those are `role: "system"` entries in `messages` with `clear_at: "next_user_message"`, and they are in beta, so the call lists the beta name in `betas`. Here `tools` is the list of tool definitions and `messages` is the conversation so far:

```python
import anthropic

client = anthropic.Anthropic()

response = client.beta.messages.create(
    model="claude-fable-5-1",
    max_tokens=16000,
    betas=["mid-conversation-system-clear-at-2026-08-21"],
    tools=tools,
    messages=messages,
)
```